During an on-call shift, a site reliability engineer sees one of the processes that picks up agent jobs sit idle for several minutes and then carry on. A job had been delivered a second time for a session that was still running. The deployment is based on the openshell-policy reference in Anthropic's claude-quickstarts repository, where Claude Managed Agents sessions run their tools in NVIDIA OpenShell sandboxes.

The pause matches a known open point in that reference's ARCHITECTURE.md, titled "A redelivered work item waits". The script `on-work.sh` takes a per-session lock and holds it for the worker's whole life. When a second delivery of a work item arrives for a live session, it cannot get that lock, so it blocks its poller for up to 300 seconds before it gives up.